**In what order should we roll out Claude Code under the unified HIPAA configuration? Can we turn on cloud sessions the moment it's applied?**

Wait at least 1 hour for cloud sessions. The sequence for a Claude Enterprise organization is:

1. **Before the configuration is applied:** prepare developers' computers, beginning with a backup of local work, and read what applying the unified configuration changes.
2. **After it's applied:** confirm the configuration on a computer, then check which cloud features stayed on.
3. **At least 1 hour after it's applied:** turn on Claude Code cloud sessions and Remote Control, if your organization plans to use them.

Two jobs continue afterwards: managing local session data, and having each member back up local work before you give them access to Claude Code.